Section 8.3.1, Definition of Adverse Events (AE), of the NIH/FDA clinical protocol template in Anthropic's clinical-trial-protocol skill (anthropics/healthcare repository) offers example text that authors may customize as needed. It defines an adverse event as "any untoward medical occurrence associated with the use of an intervention in humans, whether or not considered intervention-related" and cites 21 CFR 312.32(a). Under this wording, an occurrence counts as an AE even if it is not considered related to the intervention.